**Over the token threshold means compact, end of story? Or does Anthropic's Python keep-tail example test more than size?**

It tests three things before running keep-tail compaction, the beta pattern (header `compact-2026-09-04`) that summarizes older turns and keeps recent ones verbatim:

```python
conversation_tokens = response.usage.input_tokens + response.usage.output_tokens
if conversation_tokens > COMPACT_AT_TOKENS and KEEP_TURNS < turn < len(QUESTIONS):
```

Size is the first check. Output tokens count toward it because the next request resends the reply. The second check is that `turn`, the current turn number, exceeds `KEEP_TURNS`, the number of turns to keep, so the older part is never empty. The third is that `turn` is below `len(QUESTIONS)`, the number of scripted questions in the example, which skips compaction on the last turn. All three must pass.